Moving a request from a DM to a channel does not change Claude's basic abilities, which are available in any space in Claude Tag. The move can change the people involved, the tools Claude has at hand, and the location where it keeps what it learns. A correction saved in a public channel, for instance, goes to that channel's notes, while one saved in a DM stays with you.